**Q: I never asked for cost or latency columns, so why does my hillclimb report list them?**

Those come from the renderer's default set. The optional `perf_fields` array (`PerfField[]`) in `state.json` selects which runtime fields the report surfaces, and when it is absent the renderer uses `cost_usd`, `in_tokens`, `out_tokens`, `web_searches`, `tool_calls` and `latency_s`.

To choose your own, supply the array. Each entry has an `id` plus an optional `label` and `unit`:

```json
"perf_fields": [
  { "id": "latency_s", "label": "Latency", "unit": "s" }
]
```

With the built-in adapter, put it in `.claude/hillclimb/<flow>/_state.json` and it is passed through, with no custom adapter needed.